Before recommending a new tool, a sales enablement lead has to write a one-page summary of what it contains. Her question is simple: how many parts does the Crossbeam Skills plugin in the Claude marketplace have, and what are they called?

The plugin's listing shows six skills under "What's included":

- `crossbeam-api-guide`, which routes questions about getting Crossbeam data into another system
- `crossbeam-co-sell-copilot`, which helps a rep bring the right partner into an account
- `crossbeam-ecosystem-prospecting`, which builds a ranked prospecting list
- `ecosystem-informed-account-brief`, which produces a structured account brief
- `ecosystem-informed-outreach-writer`, which drafts outbound emails and sequences
- `ecosystem-powered-pipeline-prioritization`, which ranks a configured list of accounts by signal strength

Three names begin with "crossbeam" and three begin with "ecosystem", a split that she can use to organize her summary.